**The user owns the finished document**

Responsibility for a document's quality stays with the person who owns it, even after a fresh Claude instance has tested it successfully. For that reason Claude is told to recommend that the user read it through one last time personally. Claude also advises a second look at facts, links and technical details, and asks the user to confirm that the intended impact has been achieved. These recommendations make up the Final Review of doc-coauthoring, a skill that Anthropic publishes in its anthropics/skills GitHub repository.